Marisa runs internal tooling at a logistics firm. Her team already keeps its infrastructure in Terraform, and she wants the Slack channels where Claude works described in the same files, so that changes can be reviewed like any other code.

The Anthropic Terraform provider has a resource for this, `anthropic_beta_claude_tag_slack_channel`. Each instance represents one Slack channel set up for Claude Tag. The provider's documentation describes it as carrying the settings that the channel itself stores or, with `include_inherited`, the settings that apply in the channel.

Marisa installs the provider by using `source = "anthropics/anthropic"` in her configuration and running `terraform init`, which fetches it from the Terraform Registry. That is the only official source address. The provider is public beta software, and Anthropic warns that breaking changes may require updates to her configuration.